**Cached enrichment in the fraud-detection skill**

Enrichment data for the deterministic pipeline of the fraud-detection skill (Anthropic's anthropics/healthcare repository) comes from local cached files. `scripts/fetch-enrichment.js` fetches it into `$CLAUDE_HEALTHCARE_DATA/fraud-detection/data-cache/enrichment/`, and `scripts/enrichment.js` loads it. The skill gives the benefits as "no runtime auth, no drift, fully reproducible". The healthcare plugin also bundles MCP servers for CMS Coverage, ICD-10 and the NPI Registry, but these serve interactive exploration during the Adjudicate and Synthesize stages only. The pipeline does not depend on them.

```bash
node "${CLAUDE_PLUGIN_ROOT}/skills/fraud-detection/scripts/fetch-enrichment.js"
```